Running differential expression by Leiden cluster follows a clustering step on the data that came out of model training. In Anthropic's Bio-Research plugin, the scvi-tools skill demonstrates this order in steps four and five of its example workflow. Clustering is done at a resolution of 0.8 by `cluster_embed.py`:

```bash
python scripts/cluster_embed.py results/adata_trained.h5ad results/ --resolution 0.8
```

The comparison, grouped by `leiden`, is then handled by `differential_expression.py`:

```bash
python scripts/differential_expression.py results/model results/adata_clustered.h5ad results/de.csv --groupby leiden
```